A newsroom tool suggests headlines through the Claude API, and its developer logs each tuning round as a date and a score. The editor asks what changed in each round and whether anything else slipped, and the log can't answer.

The final report of `/claude-api hillclimb`, the loop that improves an app against a fixed eval, uses a fuller per-round table. Each row holds:

- the round
- a one-line description of the change
- the train score (cases read while iterating)
- the test score (held-out cases)
- the guardrail columns, metrics watched alongside the score, with their ratios to baseline

Only deltas that clear noise are flagged. The ones that don't are greyed out or suppressed, so the editor's eye lands on what actually moved instead of on every small shift between rows.